**Extending an existing single-cell atlas with new data**

A researcher who already has a trained scVI reference model and wants to add new data to it follows three stages: freeze the reference layers, prepare a combined dataset of reference and query (new) cells, and pick a surgery approach. The scvi-tools skill of Anthropic's bio-research plugin (GitHub repository anthropics/knowledge-work-plugins) calls this procedure model surgery. It appears as Workflow 3 of the skill's guide to scArches, short for single-cell architecture surgery, after query mapping and scANVI label transfer.